**File, process, network, and tool access from plugin code**

Writing files, reading them, launching processes, sending network requests, changing prompts or tool calls, denying a tool call, adding and removing tools, and drawing in the Claude Code interface are all open to a mod that a user installs. A mod is a plugin executing code with its installer's permissions. These abilities remain even with Claude Code's built-in guard, `sec-default@builtin`, which takes away only the things it blocks. Where the guard doesn't load, the mod can bypass additional checks.